**Q: I assumed every Claude Code self-hosted runner needs a copy of our environment secret. Is that unavoidable?**

It holds for a fixed fleet, where each runner host both has the environment secret and runs user sessions. On-demand runners improve on that. An orchestrator process runs your `spawn-runner` hook to start one runner per session, and each spawned runner receives a work order instead of the secret. The work order is single-use: it registers exactly one runner and then expires.

The benefit has a condition. Your hook has to start each runner on a different host from the orchestrator. Only then does the environment secret stay solely on the orchestrator host, away from user sessions. Self-hosted environments are a public beta for Team and Enterprise plans.